A chain of climbing gyms acquired two businesses this year, and each was added to the security reconciliation job on a different date. The developer had stored a single global start date, taken from the day the job was deployed.

The Compliance API's daily Security posture check defines the start per organization. Keep a list of the organizations for which the Security posture endpoint returns a 200, and store with each the `evaluated_at` of its first 200. That value is the organization's "first run", and a decision-table rule compares an activity's `created_at` against it.

An organization that the endpoint does not serve returns a 404 on every run. It counts as not read on that run, and it does not join the list of organizations that returned a 200.